A codebase that manages persistent agent memory on several clouds can't hardcode a single beta header. In Claude Managed Agents, that memory lives in memory stores (beta), and the header for store requests is set by where the request goes. Requests bound for Amazon Bedrock carry `managed-agents-2026-04-01`. Those sent to the Claude API, to Claude Platform on AWS, or to Claude Models on Google Cloud (Anthropic managed) carry `agent-memory-2026-07-22` instead, and adding the Bedrock value next to it on those platforms produces a 400 error.